A startup CFO preparing for a funding round sees a peer trading at 60 times earnings and wants a rough sense of whether the number is plausible. The comps-analysis skill in Anthropic's financial-services repository lists typical ranges for checking whether valuation multiples are reasonable. EV/Revenue, enterprise value divided by revenue, typically runs 0.5-20x and varies widely by industry. EV/EBITDA typically runs 8-25x and is fairly consistent across industries. P/E, market cap relative to net income, typically runs 10-50x and depends on growth rate. These are the skill's typical ranges, offered as a sanity check. The CFO's 60x figure sits above the P/E range, so it merits a look at the inputs and at the peer's growth rate, since the skill ties P/E to growth.